`/pacing` is a slash command in the Windsor.ai for Search Ads plugin, which Windsor.ai offers in the Claude marketplace. It shows month-to-date ad spend against budget for every connected account, client or brand. The output also includes the ones that are projected to over-spend or under-spend their budget.